# Questions people ask after Claude builds their first app

*These answers concern artifacts, the interactive apps that Claude produces in a conversation. The running example is a bucket list app for saving life experiences.*

**Can the app recommend something I haven't thought of?**
Yes. Ask Claude to add a button labeled "Surprise me with something new." Specify that tapping it sends your saved experiences to Claude, requests one new idea that fits the patterns in what you've chosen, and displays Claude's reasoning. Each suggestion comes from Claude thinking inside the tool on the fly, not from static logic written into the app.

**Can I keep changing the app after the first version?**
You can keep going in the same conversation. Follow-up messages can refine the app, expand it or take it in a new direction.

**How do I point Claude at one specific problem?**
Show it. Capture the artifact in a screenshot, draw a circle around the part that bothers you, and upload the picture with a few words like "This part. Fix this."

**I like how this app looks. Can my next tool match it?**
Claude can apply an aesthetic you like to something else. For a reading log, say "Use this same design system for a reading list tracker." For present planning, try "Make me a gift ideas app with this exact visual style."